The `document` content block with a `file` source is how the Anthropic Ruby SDK places an already uploaded file, such as a PDF, into a message to Claude. A content block is one item in a message's `content` array. This one names the file by the ID that the Claude Files API returned at upload.

```ruby
{ type: "document", source: { type: "file", file_id: file.id } }
```

Here `file` is the object returned by `client.files.upload`, which needs SDK 1.64.0 or later and no beta header.